**Worked example: one spreadsheet upload under a file check**

A Claude Enterprise organization uses file checks, the beta Inference hooks feature that lets its AI security server approve or refuse files uploaded on claude.ai. **Check files** and **Enforce verdicts** are both on, shadow mode is not in use, and this upload falls inside the rollout percentage. A member attaches a spreadsheet in a chat and begins typing a question.

The check starts at that moment. Attaching the file is what triggers it, so the spreadsheet's details head to the server while the message is still unsent.

1. Anthropic compares the spreadsheet with the organization's size limit. A file over the limit would by default be refused here, and the server would never be sent a request about it. This one is under the limit.
2. Anthropic reads the spreadsheet's sensitivity labels.
3. Anthropic sends the request, called a file frame, to the AI security server, and the upload is held.
4. The server returns its verdict within the organization's **File verdict timeout (ms)**.

Suppose the verdict is `allow`. The spreadsheet proceeds as usual and the member carries on.

Now suppose the verdict is `deny`. The upload is refused, the file isn't stored, and Claude doesn't receive that upload. The member usually sees a message made of two parts: first the `deny_reason` from the server, then the organization's custom blocked prompt message. On some screens and in older app versions, a general error or no text can appear in its place. The member might also have to remove the refused spreadsheet before the typed question can be sent.